**Why are tool results cut off in my session transcripts?**

*I fetched a Cowork transcript from the Compliance API and a long tool output just stops partway.*

You're seeing the default truncation. In Compliance API session transcripts, each `tool_use` input (what was passed to a tool) and each `text` entry in a `tool_result` (what the tool returned) is truncated to 10,000 bytes by default. The limit applies to each of those items individually. On request, up to about 1 MiB of each can be returned, so longer output is reachable but still capped. The rule is identical for local sessions, which run on users' machines, and remote sessions, which run in the cloud.